**Is there special syntax to call a connector in Cowork? A command, a tag, something?**

None is needed. Once a connector is turned on in Claude Cowork, you mention the app or the information in ordinary language, and Claude knows where to look. Prompts like these work:

```
Check what the team said in Slack about the launch
```

```
find the customer follow-up email from last quarter
```

The one condition is that the connector, meaning the link between Claude and an app such as Slack or your email, is switched on for the task. You toggle connectors from the + menu in the message box.